Todoist has a plugin listing in the Claude marketplace, found at claude.com/marketplace/plugins/todoist. The listing carries a one-line description: "Search, complete, and manage your tasks in Todoist". An "Add to Claude" link on the page, which opens in a new tab, is how the plugin is added. Below the description, the page explains what Claude can help with in Todoist and names the plugin's tools.